Dynamics 365 and Power Platform share an underlying data platform, and an AI coding agent can be connected to it through a plugin in the Claude plugin marketplace. That platform is Microsoft Dataverse, which the plugin's listing characterizes as enterprise-grade. The plugin that provides the connection between the agent and the platform is the Microsoft Dataverse plugin.